Margins on secondhand paperbacks are thin. A used-book dealer has Claude Opus 4.8 enter thousands of titles into an aging desktop catalog, working from 1080p screen images, and the developer has been asked to make each entry cheaper without wrecking accuracy.

Image size is one thing to change. For computer use workloads on Claude Opus 4.8 that are particularly sensitive to cost, 720p and 1366×768 both cost less and still perform strongly.

Effort is another. The effort parameter trades Claude's intelligence against token spend, and experimenting with its settings can help tune how the model behaves in computer use.

No single combination is ideal for everyone, so the developer runs her own trial: the same fifty titles at each resolution and at a couple of effort levels, comparing errors and cost before choosing.